A sports-statistics startup plans to tear down its Terraform-managed Claude setup in the off-season and bring it back later. The developer asks whether destroyed items can be revived.

For these organization resources in the Anthropic Terraform provider, `terraform destroy` has the following effects:

| Resource | Effect |
| --- | --- |
| `anthropic_workspace` | Permanently archived, with its Developer API keys |
| `anthropic_service_account` | Permanently archived, with its service account keys |
| `anthropic_federation_issuer` | Permanently archived |
| `anthropic_federation_rule` | Permanently archived |
| `anthropic_telemetry_destination` | Deleted |

Archiving here can't be undone, and for the first two rows it extends to the keys. The developer should check which applications rely on those keys before running the command. Some resources also have deletion protection, on by default, which makes `terraform destroy` stop with an error while it's enabled.